**Finding out why a Claude Code plugin didn't load**

When a plugin isn't working although `claude plugin validate` passed on its marketplace, the next step is to read the error raised at load time. Validation leaves some failures undetected, so running it again may reveal nothing new. Claude Code reports a plugin that failed to load together with its error, and the command that prints this information is `claude plugin list`.